**`thinking: {"type": "disabled"}` blocks per-message effort on two models**

`thinking: {"type": "disabled"}` makes Claude Opus 5 and Claude Haiku 5.5 refuse per-message effort, the Claude API beta that changes the effort level by way of a `system` message. The response is a 400 error saying that effort cannot change when thinking is disabled. Send `thinking: {"type": "adaptive"}` or omit the field to fix it. In C# and Go, the field is spelled `Thinking`.